Transcripts full of one-word user replies such as "continue" point to an agent that stops before acting. With Claude Fable 5.1, the preceding turn may have announced a step ("Next, I'll …") or asked about one the request already covered ("Shall I apply this?"). In human-in-the-loop settings like pair programming these pauses fit the workflow. On complex asynchronous jobs built on the Claude API, they leave the model's long-horizon capability partly unused, and the remedy is a finish-the-task nudge in the system prompt.